Streaming becomes an SDK requirement when `max_tokens` is greater than 21,333. This matters in a Messages API migration to Claude Sonnet 5.6, where code that ran without thinking raises `max_tokens` to leave room for thinking. Check the new limit after adding that room. A limit of 20000 stays under the threshold. Any new limit above 21,333 means that the SDK requires the response to be streamed.